**Q: Since I added a model called `acme-sonnet` to our self-hosted Claude Managed Agents server, I can't put a budget on sessions that use it. What did I miss?**

Most likely a price. The server uses model prices to compute a session's cost, so a session can't have a budget if any one of its models lacks a price. An ID that you added or mapped needs its own price when it doesn't start with a known model's ID, which is the case for `acme-sonnet`.

Add it under `pricing.models` in the settings file, with each price in quotes:

```yaml
pricing:
  models:
    acme-sonnet:
      input: "3"
      output: "15"
```

These example figures are US dollars per million tokens. Restart your servers after the edit.